The Antitrust Policy of the Model Context Protocol (MCP) project draws a line around what the project standardizes. The project may establish standards, technical requirements and specifications for use, but it shall not promote standardization of commercial terms. Terms for license and terms for sale are the examples of commercial terms that the policy gives.